The value of `anthropic-beta` is one or more beta feature IDs, the identifiers that the Claude API assigns to features in beta. Any raw HTTP or cURL request that uses such a feature is required to send this header. It is added next to the regular `Content-Type`, `x-api-key` and `anthropic-version` headers and replaces none of them. One example of an ID is `server-side-fallback-2026-07-01`, which belongs to the refusal fallbacks beta used with `claude-fable-5-2`:

```bash
-H "anthropic-beta: server-side-fallback-2026-07-01"
```